**Plugins API uploads and background scans**

A version uploaded through the Claude Enterprise Plugins API never waits for its content scan, which runs in the background when the organization has scanning on. If the upload becomes the served version, members lose the plugin until its `content_scan` reads `completed` with `pass` or `warn`. No earlier version fills in during that time. Pinning the plugin beforehand, by choosing a version with `POST /v1/organizations/plugins/{plugin_id}`, keeps members on the current version while the new one is scanned. The pin is permanent.